Nine models can have a turn ended by a safety check when they run in Managed Agents on the Claude API: Claude Haiku 5.5, Claude Sonnet 5.5, Claude Sonnet 5.6, Claude Opus 5, Claude Opus 5.5, Claude Opus 5.6, Claude Fable 5, Claude Fable 5.1, and Claude Fable 5.2. The feature is classifier refusals, and its status there is beta. Claude Mythos 5.2, Claude Mythos 5.1, and Claude Mythos 5 are listed for the Messages API on the Claude API but are absent for Managed Agents.